The marketplace root, in Claude Code, is the directory that contains `.claude-plugin/`. The file that defines the plugin marketplace is saved under it at `.claude-plugin/marketplace.json`:

```text
my-marketplace/              <- marketplace root
└── .claude-plugin/
    └── marketplace.json
```

Every relative plugin source, meaning a plugin location given as a relative path in a plugin entry, resolves from the root and not from `.claude-plugin/`.